When one connection has to serve chat in the Claude app, Claude Code, and a company's own Claude API apps all at once, two of the three options fall short. Direct API calls stay confined to the single app that issues them, while a command line tool (CLI) is useful mostly within Claude Code. That leaves one option that covers all three places: an MCP (Model Context Protocol) server hosted remotely.